A design agency's operations developer keeps a small headcount report for the agency's Claude Enterprise organization. The report counts only people who have joined, yet fewer places are free than it predicts. Several freelancers were invited recently and never replied.

Those unanswered invitations can explain the gap. On Claude Enterprise plans with a finite seat pool, an invite in the `pending` state, meaning not yet accepted, holds a seat. The seat is freed when the invite is withdrawn or when it expires.

With the Admin API, the developer can list invites using an Enterprise Admin API key that has `read:members`, count the `pending` ones in the report, and withdraw unwanted ones with the `write:members` scope. On plans without a seat pool, invites consume nothing, so no seat is held or freed there.